Sixty days is the minimum warning Anthropic gives before retiring a Claude model, and that commitment covers publicly released models. A developer scheduling a migration needs to know where such retirements are announced and which model to move to. Both answers sit in one place, where every API deprecation appears with its recommended replacement: the model deprecations page at platform.claude.com/docs/en/about-claude/model-deprecations.